A solo developer releasing an iOS 27 (beta) app may have no server to run and no safe place in the app for a key. That app can still reach Claude if it sends its requests to `api.anthropic.com`, the only destination where this method is available, and runs on real hardware with a Secure Enclave. It won't work in the Simulator. The method is App Attest authentication, which the beta Claude for Foundation Models Swift package selects with `.appAttest` and the client ID of the registered app:

```swift
let model = ClaudeLanguageModel(name: .sonnet5, auth: .appAttest(clientID: "clid_..."))
let session = LanguageModelSession(model: model)
```